An organization that already had Claude in Slack, or Claude Code in Slack, does not get a second app or a new handle when it moves on from that per-user version. People still mention `@Claude`, the same Slack app remains, and there is no data migration to run. The move alters the identity that Claude acts under and the person responsible for setting it up. The product that takes over in place is Claude Tag.